**A retry loop that never succeeds**

Diego built a server that tells subscribers about new support emails, and he stuffs the whole thread into each notification. One customer's gateway answers long threads with status 413, and his retry queue resends them all night.

His server implements webhook delivery from the Model Context Protocol (MCP) Events extension, and SEP-3415 (created 2026-10-05, status Final) sets rules for both halves of the problem. Servers SHOULD keep delivery bodies at or under 256 KiB. Receivers and intermediaries MAY reject larger bodies with `413 Payload Too Large`, so the customer's gateway is behaving correctly when it refuses an oversized thread. Servers MUST treat `413` as a non-retryable failure for that event.

Diego needs two changes. He should trim his payloads to 256 KiB or less, and his delivery code must stop retrying an event once it receives `413`.